**I assumed `target_id` on role assignment events was always a user ID, yet some lookups in our user table fail. Why?**

A user ID is only one of four things it can hold. On the `role_assignment_granted` and `role_assignment_revoked` activities from the Claude Compliance API (`GET /v1/compliance/activities`), `target_id` identifies the grantee, and its form depends on who that grantee is. A member, or an account outside the organization, is given by a user ID. A group is given by its group ID. An organization-wide grant carries the organization ID. An invitee known only by email address gets an opaque "email:" key. Read `target_type` first to learn the kind of grantee, and allow for `target_id` being absent or `null`, since it's optional.